**For a report broken down by marketplace, counting plugins at each `reach` level: which fields, which buckets?**

Group on `marketplace_id` and count on `reach`, both on the plugin object in the Claude Enterprise Plugins API. `marketplace_id` is prefixed `marketplace_` and identifies the marketplace holding the plugin, whether that is one of the organization's marketplaces or a member's personal one.

`reach` needs four buckets: `contained`, `privileged`, `remote`, and `null`, which means unclassified. A plugin that declares an MCP server or a CLI is an example of `remote`. The value applies to the served version, the one members get, so a newer unserved version is not reflected in your counts. For an older version, the stored value can understate its reach.